**Q: My understanding is that I can schedule work for Claude and still change the output before anyone sees it. Correct?**

A: Yes, according to Anthropic's Claude product overview page. It says users can "Hand off tasks on the go or on a schedule, steer from anywhere, and edit anything before it goes out." The page also points users to connectors for the tools they already use. One of its illustrative prompts combines scheduling with review: every Monday, pull last week's numbers from Amplitude and BigQuery and put them in a deck "I can review before it goes out." That demo, labeled "Opus High," ends with "Now standing: Mondays before stand-up."